Background work that Claude starts through sub-agents may still be running when a `ResultMessage` arrives. In the Claude Agent SDK for Python, an application that then called `disconnect()` could lose that work silently. Release 0.2.194 addressed the problem with an option that makes `receive_response()` continue past the `ResultMessage` while those background sub-agents run, yielding their results as they complete. That option is named `wait_for_background_agents`, and the extra reading happens when it is enabled.